**Self-test: inference settings on a self-hosted Claude Managed Agents server**

**1. Your model gateway accepts only Amazon Bedrock's InvokeModel requests. What do you set?**
Set `inference.provider` to `gateway` and `inference.gateway.format` to `bedrock-invoke`. The other formats are `vertex-raw-predict`, for the `rawPredict` format of Claude Models on Google Cloud (Google managed), and `anthropic-messages`, for Claude API requests that need short-lived tokens, a different credential header, or the gateway's own model IDs.

**2. A Google Cloud project offers Claude Haiku 4.5 as `claude-haiku-4-5@20251001`, and agents name `claude-haiku-4-5`. How do you connect the two?**
Add an override to the `vertex` provider's settings:

```yaml
inference:
  model_id_overrides:
    claude-haiku-4-5: claude-haiku-4-5@20251001
```

The Claude API ID goes on the left and the account's ID on the right. They must identify one model, since requests are built for whichever model the agent names.

**3. On Docker Compose, `.env` has the gateway's address in `ANTHROPIC_BASE_URL`, and your shell exports another value. Which one wins?**
The shell's value wins. Keep the settings in `.env`, and prefix each `docker compose` command with `env -u ANTHROPIC_BASE_URL -u ANTHROPIC_API_KEY -u ANTHROPIC_AUTH_TOKEN`.

**4. On Kubernetes, can the gateway key be stored as `llm-gateway-key` or `HTTPS_PROXY`?**
Neither works. Only capital letters, digits, and underscores are allowed, and the server chart refuses names that it or the server uses elsewhere. Choose something like `LLM_GATEWAY_KEY`, give that name in `credentials.env`, and store the key under it in the `cma-server-upstream` Secret (renamed under `earlierNames: true`). The chart then hands the variable to the servers.

**5. A gateway holds each streamed reply until it is complete. What is the risk?**
Long replies can fail. The gateway has to pass streamed replies on as they arrive.